**I'm writing up how our Go service handles data. Is it accurate to put "files uploaded to Claude are deleted after 24 hours" because we pass `ExpiresInSeconds: anthropic.Int(86400)`?**

Hold off on that sentence. File expiry in the Claude Files API is not a guaranteed-deletion control, so the setting alone doesn't support a claim about deletion. `ExpiresInSeconds` in the Go SDK's `anthropic.FileUploadParams` sets when the file expires, counted from the upload, and a message request that references the file after that point fails.

Before you rely on expiry for data handling, read the File expiration section of the Files API documentation at `https://platform.claude.com/docs/en/build-with-claude/files.md`, and base your write-up on what it says.